A research tool that Tomasz maintains hands work to several subagents, and he wants each one's output in its own column. He turned on `includePartialMessages` in the TypeScript Agent SDK and grouped the stream events by `parent_tool_use_id`, but everything fell into a single bucket.

Nothing is broken. On `SDKPartialAssistantMessage`, the message with `type: "stream_event"`, `parent_tool_use_id` is always `null`, even though its declared type is `string | null`. Stream events are emitted only for the main session, so there is never a subagent to point at.

Tomasz has two ways to tell which subagent produced what. He can read complete messages, which carry both `agent_id` and `parent_tool_use_id`. He can also enable the `forwardSubagentText` option, which delivers subagent text and thinking as complete messages. His columns should be built from complete messages, with stream events reserved for the main session's live output.